Which Bedrock offering you call decides which Claude models can get cheaper retries after a refusal. Six models qualify on Amazon Bedrock: Claude Sonnet 5.5, Claude Opus 5, Claude Opus 5.5, Claude Fable 5, Claude Fable 5.1, and Claude Mythos 5.1. A different three qualify on Amazon Bedrock (bedrock-runtime): Claude Sonnet 5.6, Claude Opus 5.6, and Claude Fable 5.2. In both cases the Messages API feature is fallback credit, in beta, which credits a retry sent to another model.